**Q: I heard that brand.ai's enterprise clients used to spend about $5M a year on brand compliance and now spend far less. Is that right?**

Yes, according to Anthropic's case study on brand.ai, whose brand management platform is powered by Claude. The case study reports that enterprise clients cut their brand compliance costs from $5M per year to a small fraction of that amount. It doesn't give an exact figure for the new cost. Brand compliance here means the routine work of keeping content in line with a brand's standards. The case study also says that consistency improved while the costs fell, and it ties the change to brand.ai automating routine brand management tasks.